**Q: My request runs in fast mode. A fallback attempt will always be fast too if I leave `speed` off the entry, right?**

Not always. In the Claude API's beta Messages API, a `fallbacks` entry (a substitute model tried after a policy decline) has an optional `speed` field, the inference speed mode, which takes `"standard"`, `"fast"` or null. With the `server-side-fallback-2026-07-01` beta header, omitting it gives `fast` speed only when two conditions hold: the request sets `speed` to `fast`, and your organization can use fast mode on the entry's `model`. If either fails, the attempt runs at `standard` speed. Setting the field to `null` also yields `standard`:

```json
"fallbacks": [{"model": "<substitute-model>", "speed": null}]
```